# Reference note: reading Claude Code's default Ctrl+X chords

A chord in Claude Code keybindings is several keystrokes written with spaces between them and pressed in order. `ctrl+k ctrl+s`, for instance, is Ctrl+K, a release, then Ctrl+S. No more than 3 seconds may separate consecutive keystrokes, or the chord is canceled with a brief notice.

Claude Code ships chords on the `ctrl+x` prefix in six contexts, a context being the part of the app where a binding applies.

| Context | Default chords | Minimum version |
| :- | :- | :- |
| `Chat` | `ctrl+x ctrl+k`, `ctrl+x ctrl+e`, `ctrl+x ctrl+=`, `ctrl+x ctrl+-`, `ctrl+x ctrl+_`, `ctrl+x =`, `ctrl+x -` | |
| `Chat` | `ctrl+x enter` | v2.1.247 |
| `Chat` | `ctrl+x ctrl+a`, `ctrl+x tab` | v2.1.260 |
| `Chat` | `ctrl+x ctrl+s` | v2.1.275 |
| `Task` | `ctrl+x ctrl+b` | |
| `PermissionPrompt` | `ctrl+x r` | v2.1.335 |
| `PermissionPrompt` | `ctrl+x ctrl+r` | v2.1.337 |
| `PermissionPrompt` | `ctrl+x y`, `ctrl+x o` | v2.1.345 |
| `DiffPanel` | `ctrl+x b` | v2.1.260 |
| `Pane` | `ctrl+x left`, `ctrl+x right`, `ctrl+x up`, `ctrl+x down`, `ctrl+x x` | |
| `PaneField` | `ctrl+x x` | |

Some second keystrokes in the table are special key names rather than characters: `enter` (also spelled `return`), `tab`, and the arrow keys `up`, `down`, `left` and `right`. The keybindings file, `~/.claude/keybindings.json`, accepts further special names. These are `escape` or `esc`, `space`, `pageup` and `pagedown`, `home` and `end`, and `backspace` and `delete`. Mouse wheel scroll events are written `wheelup` and `wheeldown`.